Priya runs IT operations at a logistics firm, and her director has asked how active the whole company was over the last quarter. The director wants an overall picture of the organization between two dates, and Priya would like to pull it with a script.

The Claude API has a beta endpoint for this, called "Get Activity Summaries". It returns activity summaries that are organization-wide and that cover a date range, which matches both parts of the request: the whole company, and a set period.

Priya's script sends a GET request to this path:

```
GET /v1/organizations/analytics/summaries
```

The path sits under `/v1/organizations/analytics/`, and the method is GET. The period Priya cares about, the last quarter, is her date range. Get Activity Summaries belongs to the beta part of the Claude API, so she notes its beta status in her script's documentation.